**Claude Tag API requests the Activity Feed skips**

`GET` requests to the Claude Tag API (beta, Claude Enterprise only) record no Activity Feed event. Two other kinds of request are skipped as well: those refused before anything is stored, and those that change nothing. The last kind has one exception. A request that changes nothing but sends a secret is not among the skipped requests.